A build engineer has a review rule that consults two automated assessments of a pull request, and she would rather have both begin at once than one after the other. In Claude Approvals these assessments are classifiers, such as `claude/code_review` and `repo/change_risk`, whose answers a condition can read. The `run` key in `.claude/approvals.yml` sets whether a rule's own classifiers start in turn or together.

`run` takes `sequential` or `parallel`. The file-level default is `sequential`, and a rule uses the file's value unless it sets its own. She changes just one rule:

```yaml
# under rules
  - purpose: "Two people, or one when review passes and risk is moderate."
    paths: ["src/**"]
    run: parallel
    verdict: { claude: comments, seats: 2 }
    override:
      - { if: "claude/code_review = pass AND repo/change_risk <= medium", verdict: { claude: approves, seats: 1 } }
```

Writing `run: parallel` at the top level would instead make it the default for every rule in that file.